A **seat tier** in Claude for government is a bundle of two controls: the Claude models that a user may access and the amount that the user may spend in a given period. Membership is exclusive. Each user in the organization sits on exactly one seat tier or is unassigned, so nobody holds two tiers at once. Organization owners review the tiers available to their organization at **People > Tiers** in the organization admin portal.